**Not served, not billed, worth retrying**

When it can't determine whether a linked customer is billable, the Claude API doesn't serve the request and doesn't bill it. A request that bills no customer is refused with the same error if your own organization's billing settings can't be read. In linked billing (beta), both cases surface as a 503 `overloaded_error`. Send the request again with backoff, pausing no less than any `retry-after` header in the response specifies.